**How Claude's GitLab API calls get authenticated in Claude Tag**

When Claude calls the API of a connected GitLab host from Claude Tag, the request receives the connector's access token without anyone attaching it by hand. The token is added outside the sandbox, as the request crosses the network boundary, and this happens for each API request to that host. The component responsible for this automatic injection is called Agent Proxy.